On Tuesday, a music-lesson marketplace generated a fresh secret for verifying Anthropic's alerts and queued the config change for Thursday's release. Minutes later its receiver began rejecting signatures, even on a second attempt at an alert first sent before the swap.

That is how secret replacement behaves for organization webhooks, in beta on the Claude API. Calling `POST /v1/organizations/webhooks/{webhook_endpoint_id}/regenerate_signing_secret` (with the `anthropic-beta: webhooks-2026-10-07` header) ends the old secret at once, with no period in which both work. From then on, Anthropic signs every delivery with the new secret, and that includes retries of earlier events.

The fix is to load the new `whsec_` value into the receiver immediately, outside the release schedule. Anthropic drops an event once all its attempts fail, so the team should also confirm that the endpoint's `state` is `enabled` and check for events missed during the gap.